**Q: Which files must exist before initiating-coverage report assembly starts?**

Five. Step 1 of the Task 5 (Report Assembly) workflow, in the equity-research plugin of Anthropic's anthropics/financial-services repository, tells Claude to verify these inputs:

- `[Company]_Research_Document_[Date].md` (Task 1)
- `[Company]_Historical_Financials_[Date].xlsx` (Task 1)
- `[Company]_Financial_Model_[Date].xlsx` (Task 2, with Task 3 tabs)
- `[Company]_Valuation_Analysis_[Date].md` (Task 3)
- `[Company]_Charts_[Date].zip` (Task 4)

If any of Tasks 1-4 is incomplete, Claude is told to stop and tell the user which tasks need finishing first. The finished report is written as `[Company]_Initiation_Report_[Date].docx`.